A new systems analyst has listed exactly which actions each company agent may take, and a colleague asks her how long those rights stay switched on. Anthropic's guide "Zero Trust for AI agents" treats these as two different questions. Permission models define what agents can do. Privilege scoping determines when those permissions apply and how long they last. The distinction matters because static permissions granted at deployment remain active indefinitely, which the guide says creates persistent exposure. Dynamic privilege scoping grants access only when it is needed and revokes it automatically. That limits both the blast radius, meaning how far a compromise can spread, and the exposure window, meaning the time during which access is open. The analyst's list settles the first question, and she still has to choose a scoping approach.